After adding the `anthropic` crate to a command-line tool, a developer at a 3D printing service can't find any method for registering the company's Amazon S3 bucket. He considers dropping the SDK and building the HTTP requests himself.

No workaround is needed. Registering a bucket belongs to customer-owned storage in Enterprise Frontier Safeguards (EFS, in beta), which keeps a workspace's Sealed Safety Data in your own cloud account, and it goes through the Admin API. In the Anthropic Rust SDK, the Admin API methods have to be turned on with a Cargo feature:

```bash
cargo add anthropic --features admin
```

With the `admin` feature on, he sets `ANTHROPIC_AUTH_TOKEN` to an access token with the `org:admin` scope, from an account with the admin role, and unsets `ANTHROPIC_API_KEY` so that the SDK sends the token.